**Why do restored fallback states raise an error after I trimmed my model list?**

*We cut our refusal fallback list from three models to two. I thought the saved state identified a model by name, so why do old conversations error?*

The state doesn't hold a model name. In the Claude SDKs' client-side refusal fallback middleware (beta), which retries refused requests on the models you list, `BetaFallbackState` keeps an index: the position of the entry that took over. Because the index is a position, a state used with a shorter list raises an error. A conversation that had moved to your third entry now points at a position that a two-entry list lacks. When you shorten the list, update the stored indexes to match it or give those conversations a new state.